`cosign verify` and `cosign verify-attestation --type slsaprovenance1` check the signatures and the provenance of a Claude Enterprise MCP tunnel release. This script needs cosign 3 or later and runs both commands on the chart and the two images, with real digests replacing the placeholders.

```bash
(
  set -- \
    --certificate-identity-regexp '^https://github\.com/anthropics/(mcp-gateway|tunnel)/\.github/workflows/publish\.yml@refs/heads/main$' \
    --certificate-oidc-issuer https://token.actions.githubusercontent.com
  for REF in \
    us-docker.pkg.dev/anthropic-public-registry/charts/tunnel@<chart-digest> \
    us-docker.pkg.dev/anthropic-public-registry/images/tunnel-gateway@<gateway-digest> \
    us-docker.pkg.dev/anthropic-public-registry/images/tunnel-client@<client-digest>
  do
    cosign verify "$@" "$REF" > /dev/null &&
      cosign verify-attestation --type slsaprovenance1 "$@" "$REF" > /dev/null &&
      echo "Verified $REF" || exit 1
  done
)
```